Application code that wants caption or transcription text from a Zoom meeting on Windows can pass in up to two optional functions, one for automatic live transcription and one for manually typed captions. The Zoom plugin's Meeting SDK captions example, in the `anthropics/knowledge-work-plugins` repository, accepts them as `onTranscription` and `onCaption` and saves them in the members `m_onTranscription` and `m_onCaption`. The class that holds them is `ClosedCaptionControllerEventListener`, whose implementation file opens the SDK namespace with `using namespace ZOOMSDK;`.

```cpp
ClosedCaptionControllerEventListener(
    TranscriptionCallback onTranscription = nullptr,
    CaptionCallback onCaption = nullptr
);
```